Aisha maintains a search assistant for her university library's policy handbooks. It cuts documents into small pieces and fetches the ones that seem relevant. Too often it fetches the wrong piece, since a paragraph like "the limit is 30 days" doesn't say which policy it belongs to.

Her setup is retrieval-augmented generation (RAG), and the technique that fits her symptom is contextual retrieval. It improves RAG accuracy by adding context to each chunk before the chunk is embedded, that is, converted into the representation used for search. The Claude Cookbook recipe "Enhancing RAG with contextual retrieval" (Anthropic, September 2024) shows the method and uses prompt caching, which caches and reuses prompt context.

For the wider system, Aisha can follow "Retrieval augmented generation" (Anthropic, July 2024), which builds and optimizes RAG systems with Claude using summary indexing and reranking.